The build-mcpb skill, part of the mcp-server-dev plugin in the anthropics/claude-plugins-official GitHub repository, gives a three-step Node pipeline for producing an MCPB bundle, a local MCP server packaged with its runtime. Dependencies are installed first, esbuild then bundles the TypeScript entry file into `server/index.js`, and the `mcpb` tool packs the result. When native dependencies resist bundling, the skill allows copying `node_modules` wholesale instead.

```bash
npm install
npx esbuild src/index.ts --bundle --platform=node --outfile=server/index.js
# or: copy node_modules wholesale if native deps resist bundling
npx @anthropic-ai/mcpb pack
```